A team that accesses Claude through AWS and wants scheduled deployments, webhooks, credential vaults, or multiagent orchestration can get all of them on Claude Platform on AWS. These capabilities are parts of Claude Managed Agents, which that platform offers. The same availability extends to agents, environments, sessions, memory stores, and self-hosted sandboxes. Claude Platform on AWS is run by Anthropic, with AWS supplying authentication, IAM-based access control, and billing through AWS Marketplace.